Workflow runs in Claude Managed Agents (beta) have no approval step before they start. A workflow is a program that an agent writes to run many agents, and the agent starts a run in the same turn that it writes the workflow. To review a plan first, tell the agent to describe the run and wait for your approval.